**Worth renaming tools with prefixes before enabling tool search?**

*We merged tools from two services and ended up with names like `create_issue`, `list_prs` and `post_message`. Renaming is a chore, so what does it buy us on the Claude API?*

It lets one search match a whole group. The tool search tool searches tool names, among other fields, so a shared prefix by service or resource gives related tools something in common. Renamed, your tools would be:

```text
github_create_issue
github_list_prs
slack_post_message
```

Now a regex pattern such as `github_` matches both GitHub tools in a single search, and `slack_` matches the Slack group. Consistency is what makes this work: apply the same prefix scheme to every tool from a service, including the ones you add later.